Consider a Claude Enterprise MCP tunnel with two Docker Compose installs on one host, one of them stopped. Checking the tunnel's certificate authorities (CAs) involves both, each from its own deployment directory. Helm installs are handled likewise, each by its own name and cluster context. A host that was added later uses the CA of its first host, and the forward proxy's CA is not one you should expect to see. The step that collects these values is printing the CA fingerprint.